The ground rules of `/claude-api latency-optimize`, the claude-api skill's workflow for reducing waits in Claude API applications, number six and are fixed. They exist to protect the result, and they hold however the user prefers to work. Outside those six, the user decides: which changes get examined, how deep the work goes, how frequently it checks in, what form the answer takes and when it ends. Where the user has not specified one of these, the workflow makes a sensible choice, states the assumption and continues.